**Ranking of image-volume controls**

The options for limiting image volume under preserved thinking on the Claude API have an order. Downscaling at ingestion is first: it makes retaining every image affordable and is the single option that loses nothing. Returning images inside `tool_result` blocks is second, because server-side context editing can clear those later. A client-side cap on user-turn images is for cases where it cannot be avoided. Preserved thinking, on models such as Claude Fable 5.2, invalidates reasoning that follows any client edit to earlier messages.